**Q: I match on success and error for my Claude batch results in Rust. What about a request that was canceled or expired? Where does that show up?**

It shows up as another case of the same enum. In the Anthropic Rust SDK, `line.result` for the Message Batches API is a `MessageBatchResult`. Match `Succeeded(result)` and `Errored(result)` by name, then add a catch-all arm for canceled or expired requests. Calling `kind()` on the caught value tells you its kind:

```rust
let id = line.custom_id;
match line.result {
    MessageBatchResult::Succeeded(result) => {
        println!("[{id}] {:?}", result.message.stop_reason);
    }
    MessageBatchResult::Errored(result) => {
        eprintln!("[{id}] {:?}", anthropic::ErrorEvent::from(&result.error).kind());
    }
    other => eprintln!("[{id}] {}", other.kind()), // canceled or expired
}
```

Inside the `Succeeded` arm, check `stop_reason` before using the text, since the message may have been refused or cut off.